A crossword constructor named Wei Ling has a clue-suggestion script built on a Claude SDK. It has worked with no credential in the code ever since she ran `ant auth login`. Now she wants to send one raw request with cURL to inspect the response, and she assumes cURL will be recognized the same way.

It won't be, because only the SDKs and the `ant` CLI locate the stored access token by themselves. With cURL she has to attach the token, and she has to do it on every request, by adding this option:

```bash
-H "Authorization: Bearer $(ant auth print-credentials --access-token)"
```

The shell runs `ant auth print-credentials --access-token` first and places the token in the `Authorization` header after `Bearer`. The Claude API then treats the call as coming from Wei Ling, in the workspace she selected at sign-in.